**What's "Desert Rose" in Anthropic's skills repo? I saw the name in a folder listing.**

Desert Rose is one of the themes in the theme-factory skill, which lives in Anthropic's GitHub repository anthropics/skills. Skills are folders of instructions, scripts and resources that Claude loads dynamically for specialized tasks. This theme is defined in the file `skills/theme-factory/themes/desert-rose.md`, which describes it as "a soft and sophisticated theme with dusty, muted tones perfect for elegant presentations." The file gives the theme's color palette, its typography and a short list of the kinds of projects it suits.